**Keeping an older model on Vertex AI, Bedrock Mantle or Foundry**

Vertex AI, Bedrock Mantle, Foundry and some sign-in methods give Claude Desktop no list of models. On third-party deployments of that kind with no models configured by the administrator, v19.39161.7 (2026-12-21) set a new starting point for new sessions that have no saved model. Foundry sessions began on the model that the name `sonnet` stands for, and the rest began on the model that `opus` stands for. An administrator who wants an older model to stay must add it to `inferenceModels`.